A two-person startup is making a data-cleaning service in which Claude runs command-line utilities over uploaded CSV files. One founder assumes that those commands will execute on an isolated machine at Anthropic, so the infrastructure plan has no line for one.

The plan needs that line. The Claude API's bash tool (`bash_20250124`) is a client-side tool, as is the text editor tool (`text_editor_20250728`): Claude only requests an action in a `tool_use` block, and the startup's own code carries it out. Anthropic hosts no sandbox for client-side tools. A sandbox, meaning an isolated place where commands run, is the developer's to host.

For the bash tool, a container or a virtual machine is a suitable choice. The founders provision one, execute Claude's commands inside it, and return the output in a `tool_result` block.